**How do I name a version number when a Claude Managed Agents session points at its agent?**

Use the object form of the `agent` field. A `POST /v1/sessions` request in the `managed-agents-2026-04-01` beta accepts two ways of identifying an existing agent. The short way is the bare ID string:

```json
"agent": "agent_abc123"
```

The longer way is an object whose `type` is `"agent"`, with the agent's `id` and a numeric `version`:

```json
"agent": { "type": "agent", "id": "agent_abc123", "version": 1 }
```

A plain string has no place for a version, so the object is the form that carries one. Note that `version` is written as the number `1`, without quotes. In both forms the ID is the one returned by `POST /v1/agents`, which must be called first.